**Checking a design against Agent Platform feature support**

A service that caches prompts, asks for citations and returns structured outputs can run on Google Cloud's Agent Platform, because prompt caching, citations and structured outputs are all supported there. So are thinking, tool use and the Messages API itself. Two further features come with qualifiers: fast mode is limited to supported models, and Resumable Messages is a beta. The offering with this support is Claude Models on Google Cloud (Google managed).